An auction house generates catalog blurbs with Claude Haiku 5.5, with reasoning switched off for speed. For high-value lots, someone raises the effort level to `max`, and exactly those requests begin returning 400 errors.

The cause is the combination. On Claude Haiku 5.5 and Claude Opus 5, the Messages API accepts `thinking: {"type": "disabled"}` only when `output_config.effort` is `low`, `medium`, or `high`. At `xhigh` or `max`, the request fails with a 400 error.

One fix keeps thinking off and caps effort:

```json
{
  "thinking": {"type": "disabled"},
  "output_config": {"effort": "high"}
}
```

The other fix removes the `thinking` field for those lots. Both models then use adaptive thinking, in which Claude determines whether and how much to think. Switching to a token budget with `"enabled"` is no way out, because Haiku 5.5 and Opus 5 reject it with a 400 error.